Data that an eval runner failed to record usually can't be reconstructed after the full run, and a field that is missing or zero once will be missing or zero on all N cases. A printed score alone is not enough to check for this. Before computing anything for a Claude app, the claude-api skill's workflow inspects one written row for `model`, `usage`, the trace file and the chosen guardrail fields, repairing the runner until none is absent or trivial. That row comes from the pilot run, over a few inputs or, if cheap, all of them.